Ngozi runs platform tooling for her company's engineers, and the helpers they delegate to in Claude Code worry her. She wants results that arrive in a predictable shape, she wants to hear about it when a helper gets stuck, and she doesn't want a helper holding more capabilities than its job calls for.

Those helpers are subagents: isolated assistants that work in their own context windows and return focused summaries. Reliable Claude Code subagents are designed with three things, and each matches one of her concerns. A structured output format gives the returned result a defined shape. Obstacle reporting has the subagent say what got in its way. Limited tool access restricts which tools the subagent can use. Ngozi can make all three part of the design of each custom subagent that her team asks Claude to write.